To see uncommitted changes while Claude is editing, a Claude Code user working in fullscreen mode can open a panel that sits beside the conversation. Uncommitted changes are edits that have not yet been recorded in a commit, and this panel displays them as Claude makes its edits. Fullscreen mode is the condition Anthropic's changelog attaches to the feature. The panel is called the diff panel, and the command that toggles it is:

```
/diff
```